Priya ran a script that asked Claude to describe each piece of her company's wiki, and her manager asked how much repeated document text was actually being reused between calls. She had been guessing from the bill.

The `ContextualVectorDB` class in the Claude Cookbook guide "Enhancing RAG with contextual retrieval" (Python, published September 13, 2024) measures this directly. Prompt caching stores a document once so later requests can read it back. For every response, the class accumulates `usage.input_tokens` (uncached), `usage.cache_read_input_tokens` and `usage.cache_creation_input_tokens`. It then divides cache reads by the sum of all three and multiplies by 100, returning 0 when the total is zero:

```python
total_tokens = (
    self.token_counts["input"]
    + self.token_counts["cache_read"]
    + self.token_counts["cache_creation"]
)
savings_percentage = (
    (self.token_counts["cache_read"] / total_tokens) * 100 if total_tokens > 0 else 0
)
```

The result is the percentage of all input tokens that were read from cache.